**Q: I'm building an eval for the summarization feature of our Claude app. While I'm in there, should I fold in search and email drafting so one suite covers everything?**

Keep it to summarization. An eval for a Claude-powered application should cover one flow, meaning one distinct job that the app performs. Three flows call for three separate evals, and an app with six flows needs six. A grand unified eval that spans them all is a known way for eval-building to go wrong. Build the one you set out to build and stop there. When search or email drafting needs measuring, give each its own eval with its own input examples and grading method.